A buying signal supplied by `lead-finder`, for example a newly filed permit, an opened location or a posted role, is the strongest hook for a prospect email. Next comes a connection or customer the two parties share, then a detail of the prospect's business that the owner can honestly speak to, and last a relevant result the owner delivered for a similar customer. The ranking serves a strict standard: merging a company name into a template is not personalization, and the message must fit only its recipient. Anthropic's outreach-composer skill, in the Small Business plugin, sets both the order and the standard.